**What `command` or `url` do I give the local Microsoft 365 server?**

*I've configured plenty of MCP servers. Since the local Microsoft 365 connector in Claude Desktop on 3P runs as a process on the device, I added a `command` field and a `transport` to its entry. Now it's not in settings.*

Remove them. If a `url`, `transport`, or `command` field is mixed into the local connector's managed configuration entry, Claude Desktop rejects the entry while parsing the configuration, and the connector doesn't appear in settings. Any one of those three fields causes the rejection. The server is part of the app, so nothing else needs to be installed on the device, and it activates only from managed configuration. To confirm that the entry was dropped, look in `main.log` in the Claude Desktop logs directory for a line naming it.